**Telemetry from Claude apps gateway**

Claude apps gateway, the self-hosted service between Claude Code clients and a model provider, relays usage telemetry to the organization's own observability stack. By default, each configured destination receives OpenTelemetry Protocol (OTLP) metrics that include token counts, model, and user identity. Logs and traces are not sent by default; they are opt-ins that an operator enables separately for each destination.